Order matters when the issuer entry of a self-hosted Claude Managed Agents server names several audiences. The server's browser console compares every token with whichever audience comes first, and it signs people in through the identity provider application that was registered for the terminal login. Put that application's audience at the top of the list, which is the issuer entry's `audiences`.